**Sending blocked users to the organization's own request page**

Some Claude Desktop users reach a Claude apps gateway's spend limit, or the token limit, and have no way to ask for more inside the app. From version 20.24353.0, an administrator can give them a **Request more** button that opens a page the organization runs. The order matters: update the devices first, since older versions don't recognize the key, and then put the page's address in `usageLimitRequestUrl`.